**Q: I believe I can switch off a community skill in Claude for Legal's hub plugin while keeping its files on disk. Correct? And how do updates work?**

Correct. In the `legal-builder-hub` plugin, `/legal-builder-hub:disable` disables a community skill without removing its files. For removal, `/legal-builder-hub:uninstall` uninstalls a community skill that was installed via the hub. Both commands are backed by the same underlying skill, called skill-manager.

Updates have two mechanisms. The `/legal-builder-hub:auto-updater` command checks for updates to the community skills you have installed. Separately, a scheduled agent named registry-sync periodically checks the watched registries for updates.